**Subagent frontmatter hooks, `@skills-dir` plugins and `extraKnownMarketplaces` before trust**

Frontmatter hooks in a project subagent, a project `@skills-dir` plugin, and `extraKnownMarketplaces` entries coming from the repository or from an `--add-dir` directory stay unused in Claude Code until the folder has workspace trust. This applies to `claude -p` and SDK sessions in a never-trusted folder. It also applies to an interactive terminal session where you trusted only a parent folder, and in that case Claude Code offers no trust dialog for these items.